An engineer at a logistics firm is preparing an internal web portal with embedded Zoom meetings for its office in China, and she sees a commented-out line in the example code that she is unsure whether to enable. The example comes from the Client View skill in the partner-built Zoom plugin (anthropics/knowledge-work-plugins), which covers the full-page meeting interface of the Zoom Meeting SDK for Web.

The line sets the CDN path for the SDK's library files:

```javascript
ZoomMtg.setZoomJSLib('https://source.zoom.us/{VERSION}/lib', '/av');
```

According to the skill, this step is optional and is meant for China or custom hosting, which is why it ships commented out. Her deployment is one of the cases it names. In the initialization flow it comes second, after `ZoomMtg.checkSystemRequirements()` and before `ZoomMtg.preLoadWasm()` and `ZoomMtg.prepareWebSDK()`.